**Just checking my understanding before I tell my team: our org admins can edit or remove the custom roles in our Anthropic organization, but the built-in ones are off limits even to them. Have I got that right?**

You have. The schema of the `anthropic_rbac_role` data source in the Anthropic Terraform provider draws exactly that line through the nested attributes of its read-only `source` attribute. Under `source.built_in`, Anthropic provisions the RBAC (role-based access control) Role, and the organization's administrators cannot change or delete it. Under `source.custom`, the organization's administrators can both change and delete the role. Those two kinds may not be the full list forever: the schema says more values of `type` may be added, so a role that is not `built_in` should not be assumed to be `custom`.